**Q: I'm new to the Claude Code Migration Kit and have been browsing the run1-toml example. I assumed the receipts backing up those files would be in the same folder. Am I looking in the right place?**

They are kept elsewhere. The receipts behind the run1-toml artifacts are in `RUN-NOTES.md`, which sits at the root of the anthropics/code-migration-kit-with-claude-code repository. From inside `examples/run1-toml`, that is two directories up, and the folder's README refers to it by the relative path `../../RUN-NOTES.md`. The `examples/run1-toml` folder holds the artifacts preserved from the kit's first dogfood run, a migration of the PyPI package toml 0.10.2, and `RUN-NOTES.md` is the file to open for the receipts behind them.